**Briefing: which requests go to Common Room's contact-actions skill, and how the audience is supplied**

The partner-built Common Room plugin in the anthropics/knowledge-work-plugins repository includes a skill named contact-actions. Its trigger phrases fall into two groups. Some ask for an action: "put everyone who [signal] into [sequence]", "enroll [contacts] in [sequence]", "push [segment] to the call list", "run a call blitz on [signal]" and "export [contacts] to Salesforce". Others ask about a past run: "did that go through" and "why did [contact] fail". The skill covers both, since it builds, cleans and previews an audience, acts on it, reports results for every contact, and checks on earlier runs.

One case belongs elsewhere. When one to ten named contacts need personalized messages, the compose-outreach skill writes the drafts and then enrolls them. Contact-actions places its own value in deciding who qualifies, who is left out and which action suits the signal.

Each run accepts exactly one type of audience.

*Named contacts* number from 1 to 50. Their contact IDs come from commonroom_list_objects, and a person who isn't yet in Common Room has to be saved with commonroom_create_object first. Champions who changed jobs belong here too: they come from the moves the seller approved in the watchlist skill and are passed by name.

*A segment, filter or signal* can reach up to 1,000 contacts and is expressed as a contact filter. Claude is told to check field names and values with commonroom_get_catalog and never to guess them.